Causal modeling, forecasting and machine learning are the kinds of strategic work that Anthropic said its data science team could focus on once Claude took over often rote, repetitive analytics requests. Two figures backed the claim: the share of business analytics queries at Anthropic automated via Claude was 95%, and their aggregate accuracy was about 95%. Both numbers are Anthropic's own, given in "How Anthropic enables self-service data analytics with Claude", dated June 3, 2026.